**Q: I assumed that every artifact published from a Claude Design project is open to the whole internet. So each publish event in the compliance feed is a public exposure, right?**

No. By default, an artifact newly published from a Claude Design project is visible only to the person who published it. A `design_project_artifact_published` activity from `GET /v1/compliance/activities` therefore doesn't prove public exposure on its own.

Check the `is_public` field on that activity. It is true when the artifact is publicly viewable after the call, meaning anyone with the link can see it, and false when it is not. The field is optional and can be null, so your Compliance API parser should handle those cases separately from true and false.